A markdown file comes before anything else when a portfolio review is written up in Anthropic's Claude for Financial Advisors plugin. Its first part is the allocation drift analysis, and the first thing in that analysis is the Executive Summary. The structure comes from a template, `templates/drift-analysis.md`, which Claude must read before writing, without changing its section headings or line labels. These instructions are in Step 6, the Output step, of the plugin's portfolio-rebalance-review skill.